**Q: I work in procurement, not legal. Will renewal-tracker stop me before I accept or decline a renewal?**

It will if your role is recorded as Non-lawyer. Before accepting or declining a renewal, including sending a non-renewal notice or letting an auto-renewal run past the cancel-by date, the renewal-tracker skill in Anthropic's claude-for-legal repository tells Claude to read the `## Who's using this` section of the commercial-legal plugin's config file:

```
~/.claude/plugins/config/claude-for-legal/commercial-legal/CLAUDE.md
```

When the Role there is Non-lawyer, Claude is to say that the step has legal consequences and ask whether you have reviewed it with an attorney. The skill's instruction on this gate is "Do not proceed past this gate without an explicit yes."